Only the database should be up while a backup loads into self-hosted Claude Managed Agents on Docker Compose. Which directory you use matters. The stack comes down with `docker compose down` wherever it was last started, which is the old Compose directory if a redeploy failed. From then on, all restore work happens in the old directory, beginning with `docker compose up -d --wait postgres`. One step precedes all of this: `unset CMA_SANDBOX_WORKSPACE_KEEP`, because a value in the terminal can re-enable idle cleanup.